**Four mistaken assumptions in hand-written Claude API clients**

Developers who skip Anthropic's client SDK and talk to the Claude API over raw HTTP take on details that are easy to get wrong.

**"The version header is optional."** API requests have to send `anthropic-version`, for example `anthropic-version: 2026-10-21`. The impression that it can be skipped often comes from SDK code, where the header is invisible because the SDK sets it.

**"A pinned version means a closed list of event types."** Anthropic may add variants to enum-like output values without issuing a new version, and streaming event types are one such output. A parser that crashes on an unrecognized type can therefore fail with no change on the developer's side. Error handling deserves similar care, since the conditions behind specific error types may also shift within a version.

**"Each streamed chunk replaces the last, and `[DONE]` ends the stream."** That describes the format retired by version `2023-06-01`. From that version, server-sent events carried incremental text, such as `" name"` followed by `" is"`, which a client joins together. All events were made named events instead of data-only ones, and `data: [DONE]` stopped being sent.

```python
pieces = [" Hello", " my", " name", " is", " Claude."]
text = "".join(pieces)  # " Hello my name is Claude."
```

**"Responses include `exception` and `truncated`."** Both were legacy values, and version `2023-06-01` removed them from responses. A branch that checks either one has nothing to read on that version.